An ops colleague sends the developer of a laundromat loyalty-app helper a full address, `https://example-resource.services.ai.azure.com/anthropic/`. The existing Python code for Claude in Microsoft Foundry already passes a short resource name, and the developer is about to add the address as a second argument.

It should replace the name or be left out. In the Anthropic SDK's Foundry client, `resource` and `base_url` are mutually exclusive, and API key authentication needs the key plus exactly one of them. Given `resource`, the SDK builds `https://{resource}.services.ai.azure.com/anthropic/` itself, while `base_url` takes the complete URL directly. Either of these is correct:

```python
import os
from anthropic import AnthropicFoundry

key = os.environ.get("ANTHROPIC_FOUNDRY_API_KEY")

by_name = AnthropicFoundry(api_key=key, resource="example-resource")

by_url = AnthropicFoundry(
    api_key=key,
    base_url="https://example-resource.services.ai.azure.com/anthropic/",
)
```